"Uber's CISO on building an insider threat program for AI" is an interview that Anthropic published in its Perspectives category on October 13, 2026. The subject is Philip Martin, Uber's Chief Information Security Officer (CISO). He discusses monitoring and observability for AI agents and how Uber's open-source tooling works alongside Anthropic's Enterprise Frontier Safeguards. Martin leads the team that protects Uber's data and the riders, drivers and couriers who use the platform, a marketplace with over 40 million trips and delivery orders a day.